Support agents who help customers complete forms over Zoom co-browsing need to know which fields they can see and which are masked from their view. They should also learn to use the annotation tools well, to recognize when a complex form calls for suggesting a break, and to follow privacy compliance requirements. This four-item curriculum appears under "Agent Training" in the Form Completion Assistant use case of the Zoom plugin, part of the anthropics/knowledge-work-plugins repository.